**The `claude_code.user_prompt` event in Claude Code**

`claude_code.user_prompt` is the OpenTelemetry event that Claude Code logs when a prompt is submitted. Turns that Claude Code starts on its own produce it too. Its `event.name` attribute is `"user_prompt"`. On top of the standard attributes, it carries `event.timestamp` in ISO 8601 format, `prompt_length` for the length of the prompt, and `event.sequence`, an ordering counter kept per Claude Code process rather than per session. Like other Claude Code events, it is exported only when telemetry is enabled and `OTEL_LOGS_EXPORTER` is configured.

```bash
export CLAUDE_CODE_ENABLE_TELEMETRY=1
export OTEL_LOGS_EXPORTER=otlp
```